To get scored, reproducible results from a Claude Code plugin's eval suite, a plugin author can run that suite against Claude Code itself. The run produces JSON output along with an HTML report. The command that does this is `claude plugin eval`, which arrived in Claude Code 2.1.269, and passing the `--help` flag to it shows how it is used.

```bash
claude plugin eval --help
```